The model allowlist in a supply-chain forecasting chat was copied from its Claude API deployment, and a second deployment on Claude Platform on AWS is about to launch. The chat compresses past planning cycles into a summary and resends the current cycle's messages untouched. That is keep-tail compaction, which Claude Platform on AWS offers in beta on the Messages API with `compact-2026-09-04`.

The copied list needs four deletions: Claude Mythos 5.2, Mythos 5.1, Mythos 5 and Mythos Preview are not listed for the feature there. Fourteen models remain:

- Claude Fable 5.2, 5.1 and 5
- Claude Opus 5.6, 5.5, 5, 4.8, 4.7 and 4.6
- Claude Sonnet 5.6, 5.5, 5 and 4.6
- Claude Haiku 5.5

Any forecasting flow pinned to a Mythos model needs one of these before it compacts on Claude Platform on AWS.